**Adoption** is a usage figure on a Claude plugin's page, shown on Team and Enterprise plans. It gives the number of people in your organization who used the plugin in the last 30 days. The count updates daily. It may leave out usage from older versions of Claude Code and the Claude desktop app, so it can be lower than the real number of users.